**Which plans and platforms get Claude's 1Password sign-in?**

As announced on July 16, 2026, the 1Password integration for Claude is in beta in Claude Desktop on macOS, and it works with Claude in Chrome. Four plans are covered: Pro, Max, Team and Enterprise. The feature lets Claude use logins stored in 1Password to complete browser tasks that require a sign-in. On Team and Enterprise plans there is an extra condition, because an Owner or Primary Owner has to turn the integration on first.